**Connections for Claude Tag triage**

Claude Tag request triage needs no connections and works on Slack content alone. Two kinds of connection add optional abilities. A knowledge and docs connection, such as Google Drive or Notion, lets Claude read a runbook (the team's document of standing answers) or past decisions that the team keeps in a doc. An issue tracking connection, such as Linear or Jira, lets Claude file routed items as tickets. Neither is a prerequisite for setting up triage in a Slack request channel.